**Q: Quick sanity check from someone who's been running agents on Bedrock for a while: is the `version` number in the list the latest one, and when does it go up?**

In the list of agents, yes. For Claude Managed Agents on Amazon Bedrock (beta), `version` identifies which version of the agent an item shows. It starts at 1 and increments when an update changes the agent.

What the number represents depends on the list you're reading. In the response from List Agents (`GET /anthropic/v1/agents`), it's the agent's current version. In the list of an agent's versions, each item shows a different version of that same agent, so there the field doesn't tell you which one is current in the same direct way.